**Progressive privacy masking in the Zoom plugin's Form Completion Assistant**

Progressive privacy masking is the two-tier scheme that the Form Completion Assistant use case describes for hiding form fields from a support agent during a Zoom Cobrowse SDK session. The use case belongs to the partner-built Zoom plugin in Anthropic's knowledge-work-plugins GitHub repository. Fields are sorted by sensitivity. Tier 1 covers SSNs, passwords and credit cards, which are fully masked and never visible to the agent. Tier 2 covers bank account numbers and tax IDs, which start out masked but can be unmasked with consent.